**Q: Weird pattern in our metrics: the turn right after we fail over from Claude Fable 5.2 to a backup model is slower and pricier. Why, and how do I confirm it?**

Lost reasoning is the likely cause. When a router switch, a client-side retry or a classifier refusal fallback moves a conversation from Claude Fable 5.2 to another model, Claude Fable 5.1 included, the API drops the thinking blocks that model can't read. The request succeeds and those dropped input tokens are not billed, but the model proceeds without the reasoning, which can raise cost and latency on that first turn.

To confirm, send the `thinking-binding-controls-2026-08-01` beta header. The `input_transformations` field then lists every dropped block with `reason: "model_binding_mismatch"`.